Reading through a CI log, a DevOps contractor named Elif sees the security step draft fixes and finish without scanning any code. She wants to know whether the scan was missed.

The explanation is a setting read by the ci-review skill of the Claude Security plugin for Claude Code, which the plugin's GitHub Action runs. The skill starts from a probe file, `.git/claude-security-probe.json`. On a run that is not a branch scan, `fixes_only` set to `true` means the scan is already done. The skill finds the existing report directory, the one in the probe's `reports` folder that holds the file `CLAUDE-SECURITY-COMPLETE`.

On that report it does only two steps: suggesting patches, under that step's usual conditions, and the short final report. It skips the scan, the re-check of previous findings, the completion mark and the finding explanations.